In the enumeration phase of asset-comps, a skill in Anthropic's anthropics/life-sciences repository, Claude is told to begin by profiling the subject asset, the drug whose competitors are being found. The profile covers company, target, mechanism, stage in the indication and region, key clinical data and any stated development timeline. It must come from sources, not memory, because tiering and every later comparison depend on it. When the asset can't be identified, Claude is to stop and ask the user. On an unattended run, it instead records the reason in `iteration_notes` in `progress.json` and ends the run.